The Roboflow plugin, according to its listing in the Claude marketplace, turns a connected AI agent into a "computer vision expert." Once the connection is made, the listing says, the agent gains Roboflow tools and skills. It can then manage datasets, train models, run inference and build workflows, and it can help build a computer vision pipeline with less friction.